`billing_policy`, the optional parameter that declares which organization pays for a Claude API request, is restricted in Message Batches. Billing the customer behind a user profile is not currently supported there, so a request sent to the beta `POST /v1/messages/batches` endpoint should omit the field or send `"bill_to": "self"`. One that sets `"bill_to": "user_profile"` gets an `errored` result with an `invalid_request_error`. Nobody is billed for it, and the other requests in the batch run as usual.